**Q: I run a few AI coding assistants side by side in VS Code. Just added Claude Code, and its icon is nowhere. File's open, folder's trusted, VS Code is current. What's left?**

Check for a conflict with your other extensions. When the Claude Code VS Code extension's Claude icon isn't visible, temporarily turn off the other AI extensions you have installed, then look for the icon at the top right of the editor and in the Activity Bar on the left.

The step is a temporary test for conflicts, so there's no need to uninstall anything to run it. While you investigate, you can also open Claude Code's chat panel from the Status Bar or the Command Palette.